A colleague pasted a long credential into chat, and the developer of a pottery studio's kiln-booking agent copied it into the environment file. Now the outbound link never comes up, and the developer is reading certificate files for clues.

That is the wrong layer to begin with. With MCP tunnels on Claude Platform (research preview), failures are diagnosed in order: the outbound connection to the tunnel edge, then inner TLS from Anthropic to the proxy, then routing to the upstream MCP server. When the tunnel won't connect, check the logs of cloudflared, the component that connects to the edge.

A common cause is the `TUNNEL_TOKEN` being missing, expired, or copied incorrectly, so the pasted value deserves a careful look. The other common cause is a firewall blocking outbound TCP/UDP on port 7844.